# How to bring Claude Code sessions under Zero Data Retention

Zero Data Retention (ZDR) for Claude Code stops Anthropic from storing prompts and model responses after a response is returned, apart from what is needed to comply with law or combat misuse. These steps take a Claude for Enterprise account from no ZDR to covered sessions.

1. **Confirm eligibility.** Reach out to Anthropic sales or your Anthropic account team. Only qualified accounts can have ZDR, the standard Claude for Enterprise plan does not come with it, and you cannot activate it yourself from admin settings. Anthropic performs the enablement.

2. **List every organization.** Enablement happens one organization at a time. Ask the account team to enable ZDR for each organization in which developers will use Claude Code.

3. **Check how developers sign in.** Coverage depends on authentication: a request falls under ZDR when it authenticates into a ZDR-enabled organization. A session started with a personal account, or with an API key that belongs to a different organization, is outside ZDR.

4. **Restrict logins.** Deploy the managed settings `forceLoginMethod` and `forceLoginOrgUUID`. Together they let you require that developers' claude.ai logins belong to your ZDR organization.

5. **Repeat the request when you add an organization.** An organization created later under the same account does not inherit ZDR. Contact the account team again for each new one.